**Q: Slash command written. How do I test it?**

The testing step in Anthropic's command-development skill for Claude Code, found in the plugin-dev toolkit, lists four checks:

1. Invoke the command with `/command-name`.
2. Verify that arguments work.
3. Check bash execution.
4. Test file references.

Arguments are the `$1`, `$2` or `$ARGUMENTS` placeholders in the prompt. Bash execution is the syntax that runs a command and includes its output, as in `` !`git status` ``. File references use `@`, as in `@path/to/file`, to include a file's contents. Testing is the fourth of the skill's five workflow steps, coming after frontmatter is added and before the command is refined.